**Q: A colleague told me that folding one subagent into the main agent can hurt a different subagent's domain, one I never touched. Is that a real risk in the single-agent-loop-kit approach?**

Your colleague is right. Anthropic's single-agent-loop-kit warns that a fold, which turns a subagent into a skill and tools for the main agent, hands the main agent tools that subagents still in place may also start from. Once it has a lookup in hand, the main agent can answer a neighbouring domain's question itself and stop delegating. It then answers from less information than the neighbouring subagent would have gathered. The signal can be small: in the kit's own example run, the problem showed up as one rep (one repeated run of a task) failing out of several.